A `total_vector_count` of 0 is the expected result for a Pinecone index that has just been created, because nothing has been uploaded to it. Readers following the Claude Cookbook's February 2024 Python notebook on retrieval-augmented generation with Claude and Pinecone see this figure before any embeddings are inserted. It appears in the index statistics, which come from the `describe_index_stats` method on the connected index object:

```python
index.describe_index_stats()
```